Mixed TTLs in Claude prompt caching means using both 1-hour and 5-minute `cache_control` breakpoints in a single request, where TTL is the lifetime of a cache entry. The Claude API allows this under one ordering constraint: longer TTLs must appear before shorter ones, so a 1-hour entry must precede any 5-minute entries. This Messages API request fragment follows the rule:

```json
"system": [
  {
    "type": "text",
    "text": "Stable instructions...",
    "cache_control": {"type": "ephemeral", "ttl": "1h"}
  },
  {
    "type": "text",
    "text": "Shorter-lived context...",
    "cache_control": {"type": "ephemeral"}
  }
]
```